`CLAUDE_CODE_ADDITIONAL_DIRECTORIES_CLAUDE_MD` is the setting required for Claude Code, Anthropic's agentic coding tool, to load `CLAUDE.md` files from additional directories specified with the `--add-dir` flag. Support for this loading was added in version 2.1.20, and it depends on the value being set as follows:

```
CLAUDE_CODE_ADDITIONAL_DIRECTORIES_CLAUDE_MD=1
```